When something fails inside an MCP server, what the client sees should differ from what the server records. Internal errors stay hidden from clients, who receive a message that is "helpful but not revealing", while security-relevant errors are logged on the server side. Resources also need to be cleaned up once an error has occurred. These four security practices for error handling come from `mcp_best_practices.md`, a reference file of the mcp-builder skill in the `anthropics/skills` repository.